`client.beta().organization().analytics().usage()` is the usage resource within the beta organization analytics of the Anthropic Rust SDK. It exposes one method, `list`, which takes `UsageListParams` and calls `GET /v1/organizations/analytics/usage`. Awaiting the call returns `Page<BetaAnalyticsUsageItem>`, a page of `BetaAnalyticsUsageItem` values.

```rust
// params: UsageListParams -> Page<BetaAnalyticsUsageItem>
client.beta().organization().analytics().usage().list(params).await
```